**Q: I've been estimating for years and want to confirm: when Claude for Manufacturing quotes from a similar old part's model, tolerances still come off the customer's drawing, not the old part?**

That is right. In path B of `rfq-to-quote`, the prior model supplies only a shape that is already modelled. Every dimension and tolerance on the geometry estimate is read from the customer's drawing and cites its view and zone, and a tolerance is never carried over from the prior part.

Path B also has a strict fit test in `adapt-prior-model.md`: every difference between the prior part and the drawing must be a driving parameter of the prior model. A feature present on only one of the two, or a dimension no driving parameter controls, rules path B out for that line.